When the need is a single, one-time review of one ad account, with problems sorted by how severe they are, the Supermetrics Ads & Marketing Analytics plugin for Claude has a skill for it. The review runs through Supermetrics and works on a Snapchat, TikTok Ads, LinkedIn Ads, Microsoft Advertising, Meta Ads or Google Ads account. The skill's name is `ad-account-audit`.